A person who wants processing paused during a dispute is invoking restriction, and one who wants a particular processing stopped, often marketing, is objecting. Asking for machine-readable data is portability, while asking for a copy plus information about processing is access. Fixing inaccurate data is correction or rectification, and removal, subject to exemptions, is deletion or erasure. Opting out of sale/share or automated decision-making is a regime-specific right. These are the common categories that Claude uses to classify requests in step 1 of dsar-response, a skill in Anthropic's privacy-legal plugin.